**From a topic, document, or link to a live session**

Turning a topic, a document, or a link into a live, interactive learning session is the job claimed by one plugin in the Claude marketplace. Its listing says that any of those three starting points will do and that the change takes seconds. The plugin is Kahoot!, and the tagline on its marketplace entry is "Create kahoots instantly".